The revision that every suggested patch applies to is recorded by the Claude Security plugin for Claude Code in a field called `base`. It is one of fifteen fields kept for each selected finding in a fix job. The other fourteen are `id`, `status`, `patch`, `note`, `claims`, `untested`, `tests_run`, `reviewed_paths`, `attack_paths`, `attempts`, `confirmed`, `diffstat`, `apply_check` and `decline_reason`. These records, one for each unit, make up the file `patches.jsonl`.